How many tokens did it take to summarize a short recipe-app conversation on Claude Opus 5.6? In the Claude API's example response, 144 went in and 276 came out, yet the outer `input_tokens` and `output_tokens` both read 0. The real figures sit one level down, in an entry marked `"type": "compaction"`. For on-demand compaction, a beta enabled by `compact-2026-09-04`, that entry is found in the `iterations` array of `usage`.